**Working with transactions in Anrok through Claude**

To estimate the tax on a transaction, Claude has the tool `estimate_transaction_tax`. For fetching a transaction or a summary of transactions there are `get_transaction` and `get_transaction_summary`, and for creating or updating a transaction there is `create_or_update_transaction`. These four make up the transaction tools of Anrok, the Claude marketplace plugin for reading and updating Anrok tax data.